# Questions and answers: stored values that mislead

The chain-seams guide in Anthropic's Small Business plugin, which covers defects that appear when skills are chained into commands, identifies several stored values that look authoritative and are not.

**Does "weekly" in a saved report definition make the report run?**
No. The guide states, "There is no scheduler in this plugin." No skill defines one and no runtime primitive is named, so the word is only a stored string. This holds even though nine skills offer recurrence and `/report-pack` tells the owner, "Saved. This runs the first Monday of each month."

**Is the saved definition useless, then?**
It is useful, and Claude is to save it whether or not real scheduling exists. The definition is what lets a rerun cost nothing. The pattern to follow is the saved-reports one in the `report-builder` skill, which handles a read-only folder honestly as well.

**Does a calendar's default time zone show where the business is?**
It does not. The default records the zone in which the account was created. In the guide's example, the default was America/New_York and the business was in Portland. Claude is to establish the owner's zone once, remember it, and ask the owner when it is not known.

**Which wins when an event's `timeZone` field disagrees with its timestamp offset?**
The offset wins, because it is unambiguous. A label beside a contradicting offset is treated as an artifact, and the wall-clock digits are never trusted on their own. For an event with a -04:00 offset labelled America/Los_Angeles, the offset governs, so 11:00 in the payload is read as 08:00 in Portland.